The Verification Portal profile (portal.anthropic.com) determines how far Compliance API activation spreads when you accept the terms for Enterprise Frontier Safeguards (EFS), in beta on Claude Platform on AWS. The Compliance API, which records activity, turns on for your organization and for every other eligible organization linked to that profile. An organization linked after acceptance can get it as well. Hierarchy plays no part: when a Claude Console organization has a parent organization, neither the parent nor the other organizations under it receive the Compliance API through that relationship.